An invoicing web service written in Rust receives PDFs through a form. To pass one on to Claude, the handler writes the bytes to a temporary file, uploads from that path, and then cleans up. The temporary file exists only to give the upload a path.

That detour can go. The Anthropic Rust SDK's Files API accepts data held in memory through `Upload::from_bytes`, which takes the bytes and a filename. The MIME type is set with the same `content_type()` call that is used after `Upload::from_path`, the constructor for files on disk.

```rust
use anthropic::Upload;

let upload = Upload::from_bytes(bytes, "report.pdf").content_type("application/pdf");
let file = client.files().upload(upload).await?;
```

In this code `bytes` is the PDF content that the handler already holds. The resulting `Upload` goes to `client.files().upload`, with no beta header, and `file.id` refers to the invoice in messages.